# Four misconceptions about message threads on Claude Platform

A message thread is a short-lived, server-side copy of a Messages API conversation that lets an agent upload only its newest messages on each turn. It differs from a session thread in Claude Managed Agents. Several wrong assumptions about the feature are easy to make.

**"Threads only exist on Anthropic's own API."** The Claude API is one of four places. Claude Platform on AWS, Claude Models on Google Cloud (Anthropic managed), and Microsoft Foundry also offer message threads through the Messages API, and each of them, like the Claude API, offers the feature in beta.

**"Adding `thread` to the body is enough."** Threads are not yet part of the standard API. Claude Platform gives access to experimental features and new model capabilities at that stage through beta headers, and the one that threads require is `message-threads-2026-08-12`.

**"A thread is a saved chat history."** The conversation, system prompt and tools in a thread live only in memory. They are encrypted with a key that the server manages, never reach durable storage, and are removed at most 1 hour after the thread's last use. The client still needs its own copy of the conversation, because a 404 `thread_not_found` error calls for sending everything again in a new create request.

**"ZDR is all or nothing."** Zero data retention (ZDR) does not cover message threads: `/v1/messages` with `thread` is not eligible. That status belongs to this feature alone, and using threads leaves an organization's use of other ZDR eligible features unaffected.